# Review comments on a draft runbook for Claude Code self-hosted runners

The draft below covers runners in a Claude Code self-hosted environment, a public beta feature on Team and Enterprise plans.

```text
1. Runner starts in my shell but fails as a service: restart the service.
2. Claude never answers the first message behind our proxy: raise the runner's timeouts.
3. Auto mode review: start any session in production and read the log.
4. Claude Tag session logs "off": the review is broken.
```

**Line 1.** After several immediate exits in a row, stop restarting and diagnose. Have the on-call engineer compare the manual and supervised runs by user, home directory, `PATH`, and memory limit. Note that `--configure-git` and the Anthropic git proxy each require git on the `PATH` and a writable `~/.gitconfig`.

**Line 2.** Remove this advice. If the proxy is blocking the streaming response that delivers the session's messages, larger timeouts just delay the moment the runner stops the session. Change the proxy, start a new session, and confirm that Claude answers.

**Line 3.** The check for auto mode's server-side classifier review is more specific. It needs Claude Code v2.1.341 or later on both runner and session. Start one runner, built like the fleet's, as the sole runner in a test environment. Start a session there from claude.ai/code with **Auto** chosen in the mode dropdown, and have Claude run a file-writing command such as `touch /tmp/auto-mode-check`. Then search stdout or the `--log-file` file for `auto mode server check`.

**Line 4.** Read the reason first. If Anthropic hasn't enabled the review for your Claude Tag sessions, they can run without it and log `off reason=anthropic` or `off reason=set_by_server`.